Structured outputs on the Claude API deliver the schema-conforming JSON in the response's text content block. With the Python SDK's `client.messages.create()`, the code finds that block and parses its text with `json.loads()`.

```python
response = client.messages.create(
    model="claude-opus-5-6",
    max_tokens=1024,
    messages=[{"role": "user", "content": "Extract the name: John Smith wants a demo."}],
    output_config={
        "format": {
            "type": "json_schema",
            "schema": {
                "type": "object",
                "properties": {"name": {"type": "string"}},
                "required": ["name"],
                "additionalProperties": False,
            },
        }
    },
)
text = next(block.text for block in response.content if block.type == "text")
contact = json.loads(text)
```